`CLAUDE_CODE_MAX_CONTEXT_TOKENS`, which declares the context window for model IDs that a Claude Desktop session on an LLM gateway doesn't recognize, belongs in the `env` block of Claude Code managed settings. The setting is per device, so an administrator adds it on every machine that needs the declared window. One caution applies when placing it there: new managed settings can replace Claude Desktop's policy, and the sandbox is part of what can be replaced.